Fresh keys are already generated at a mapping startup, and the developer is about to paste them into the same worker setup that leaked the old ones. The workers are the startup's own, serving self-hosted Claude Managed Agents, and the order needs reversing: close the leak, then replace the key.

If your own worker has the server API key in an environment variable, agents can read it. Remove it from the worker first. Then replace it the way you would replace the sample server API key, and replace your environment keys (`sk-ant-oat01-...`) as well.

If your own workers use the `srt` sandboxing script, sandbox code could read the environment key. Set up the script and its policy again from the documentation in the new archive, and only then replace the environment key.

Both fixes can be done before you upgrade.